Meta Ads Skills - Automations.app is a plugin listed in the Claude marketplace. Its maker is Automations.app, and it contains twelve AI agent skills for cross-platform Meta advertising. The listing names Facebook and Instagram placements among the areas covered, and individual skills carry names such as meta-ads-campaign-planning and meta-ads-cross-platform-reporting.